Late in a maintenance window, Hana, a site reliability engineer, sends a request to remove one team's Claude Code configuration and receives `503`. She can't tell whether the change went through, and she hesitates to send it again in case a second attempt does damage.

With the Claude Code Managed Settings API, a beta available only to Claude Enterprise organizations, a write that comes back with `503` might already have taken effect. Repeating it is safe. That applies to her call to `DELETE /v1/organizations/claude_code/managed_settings/rbac_groups/{rbac_group_id}`, the endpoint that deletes an RBAC Group's managed settings. Hana can resend the identical request, with the same `anthropic-beta: ce-claude-code-managed-settings-2026-10-06` header. If the retry returns the error code `rbac_group_managed_settings_not_found`, the settings have been removed.